**Key Operating Metrics in the S&P Global equity research tear sheet**

Key Operating Metrics is an optional part of the S&P Global equity research tear sheet. It shows 2-3 sector-relevant KPIs (key performance indicators) when the data provides them, such as subscriber count, same-store sales or NIM (net interest margin). If nothing sector-specific exists, ROE (return on equity) and ROIC (return on invested capital) are computed from the financials already retrieved. The tear-sheet skill says to drop it if space is tight.